**Knowing whether a clear will revoke the grant**

Before wiping a Model Context Protocol server's OAuth state in the MCP Inspector web client, it helps to know if the authorization server's grant will be revoked along with it. The web client answers that in advance: the confirmation prompt says whether revocation will happen. That prompt precedes every clearing control, whether you use the **Clear OAuth** card button, the **Clear OAuth** icon near **Disconnect**, or **Clear OAuth state and disconnect**.